Imagine ten sessions created from the same agent in Claude Managed Agents (beta), and one of them turns out to need another MCP server. That single session can be changed without affecting the other nine, because the change is an override local to it. The same holds for its tools. Timing is the constraint, as the update requires the session to be `idle`. The fields to send are `agent.mcp_servers` or `agent.tools`, and the call is UpdateSession, `POST /v1/sessions/{session_id}`.